Claude Enterprise, Anthropic's offering for deploying Claude across a workforce, has four visibility and logging features: audit logs, a Compliance API, OpenTelemetry, and an Analytics API. According to Anthropic, this visibility data feeds the DLP (data loss prevention), SIEM (security information and event management), and monitoring tools that an organization's security team already runs. Anthropic notes that audit logs are currently available on Claude Enterprise only.